Two colleagues at a logistics firm want Claude's help with spreadsheets. Devon maintains a shipping workbook that the whole department opens in Excel, and it has to stay there. Priya is starting a new route-planning tracker from nothing.

They need different products. Claude for Excel and Claude for Google Workspace bring Claude to files already kept in those apps, so Devon should use Claude for Excel; a file that had to stay in Google Sheets would call for Claude for Google Workspace.

Priya should use Claude Sheets, which puts a spreadsheet inside Claude and is in beta on Pro, Max, Ultra, Team, and Enterprise plans. It suits trackers, budgets, plans, and models that a team builds and updates with Claude. An existing file can also be imported into Claude Sheets and exported as .xlsx.